**Being asked again for a permission in a cloud session**

A repeated permission prompt for something already allowed for the session can follow a move to a new worker. If the deny and ask rules can't all be kept at that move, the allow rules scoped to the session are dropped. This applies to Claude Code cloud sessions and was introduced in version 2.1.319, released November 6, 2026.